Changing the prompt didn't help, and neither did regenerating credentials. A developer of a knitting-pattern explainer has tried five variations of her first call to Claude through AWS, and each one returns the same sentence: "Outbound web identity federation is disabled for your account".

This is the most common setup error on Claude Platform on AWS. Outbound web identity federation is an AWS STS capability that the service's gateway relies on to obtain a token for Anthropic, and it's an account-level setting. Until it is turned on, every request returns that message, whatever the request contains. One AWS CLI command fixes it:

```bash
aws iam enable-outbound-web-identity-federation
```

She runs it once for the AWS account. If the app later uses an additional AWS account, that account needs the same one-time command.